To start enabling HIPAA readiness for a Claude API organization yourself, go to `platform.claude.com/data-controls/privacy` as an organization admin who holds the HIPAA management permission. That address is the Claude Console's Data privacy page, and the control you need is the **HIPAA compliance** card. A dropdown menu may appear at the top of the page you land on. If it does and the card is missing, choosing **Organization** is the step to take.